**Q: A colleague says they asked for Verified status in the Claude directory on our organization's behalf. Is there a record of that, and of any follow-up messages from our side?**

There is. A request for Verified status is one kind of case in the Claude directory, and an appeal of a directory decision is another. When a member of your organization opens such a case, the Compliance API's activity feed records `claude_directory_case_created`. When a member replies to one of the organization's open cases, it records `claude_directory_case_replied`. Both types describe actions taken by members of the organization. This request lists them:

```
GET /v1/compliance/activities?activity_types[]=claude_directory_case_created&activity_types[]=claude_directory_case_replied
```